**Q: We're a healthcare company, and Claude only responds in our engineering channels. Is it enough to keep patient information out of just those?**

No. Protected health information (PHI) should stay out of every public channel in the connected Slack workspace, not only the ones where Claude responds. Claude Tag, the Claude app that works in Slack, has a keyword search that reaches all public channels by default, including ones it hasn't been added to. No admin setting turns the search off, though an Owner can limit it to channels Claude is in. Keep PHI out of any private channel Claude has been invited to as well, since an invitation lets Claude read it. This matters because Claude Tag is not covered by Anthropic's Business Associate Agreement.